A freelance photographer types, "How much should I set aside?" without knowing any command names. In Anthropic's small-business plugin, that wording is a listed trigger for the `tax-prep` skill, which closes the books and then prepares tax materials.

The other listed phrases are "quarterly taxes," "estimated tax payment," "1099s," "1099-NEC," "W-9s," "year-end tax prep," and "get my books ready for my accountant." The skill also triggers on any phrasing that suggests a tax deadline is coming, and on a question about net profit or YTD (year-to-date) income that sounds like worry about a tax bill.

One case goes elsewhere. If the photographer says the period's books are already closed, the request routes directly to `tax-season-organizer`, the skill that calculates the estimate or builds the 1099-NEC list.